Two tickets sit in a music school's backlog for its Claude-powered practice planner: one to bring its own encryption key, one to receive records of Anthropic staff views. The developer marks the second as blocked by the first.

That dependency can be removed. Access Transparency, which logs human views as `anthropic_access` events on the Compliance API Activity Feed, does not require customer-managed encryption keys (CMEK). Eligible customers request it through their Anthropic account representative.

The tickets are still related in two ways. Attaching a key can turn Access Transparency on, and it can't be turned off in the Claude Console or through the API. Also, with CMEK, content preserved for safety reasons is re-encrypted outside the customer's key, which emits a separate `cmek_preserve` event on the same feed. His consumer should fetch `activity_types[]=cmek_preserve` as well as access events.